An AI gateway vendor routes Claude API requests by client ID alone. One client, a garden-supply chain, qualifies under Anthropic's criteria, and it runs both an employee tool and a shopper-facing chat through the gateway.

Client ID isn't enough for that chain. On the models covered by the Platform Zero Data Retention terms, traffic is split in two. Requests for eligible end customers (the vendor's client companies) go through a workspace with zero data retention (ZDR). Requests for end customers who aren't eligible go through a separate workspace with 30-day retention.

When an eligible end customer serves Claude to its own customers, only its internal use can get ZDR. The gateway therefore sends the employee tool's requests through the ZDR workspace and the shopper chat's requests through the workspace with 30-day retention.